**Q: Budget ran out on my `/claude-api hillclimb` loop with several experiments untouched. I planned to mention them only if someone asks. Reasonable?**

List them in the final report without waiting for the question. Name each remaining lever concretely, for example: `effort=medium` looked promising on latency but the prompt wasn't re-tuned for it, the `summarize` tool description is still vague, or the eval's judge (the model that grades outputs) could move to `claude-sonnet-5-6`. Add anything that seemed to need a bigger change to the Claude app than the agreed target allowed.

The changes you did apply need the same specificity. Explain why each one helps, since the report is what lets a reviewer trust the diff enough to merge it. "Reworded the system prompt" is not enough.